Tomás runs a small outdoor-gear store on Shopify. He suspects his tents sell in a different pattern from his stoves, but every time he tries to dig into the numbers he hits a query language he never learned, and he gives up.

His problem was common. Andrew McNamara, Shopify's Vice-President & Head of Machine Learning, said in Anthropic's case study: "A lot of merchants would have to really learn how to use ShopifyQL and get pretty deep into it to get insights they needed." ShopifyQL is Shopify's query language for analytics. The case study described this requirement as a significant barrier between merchants and data-driven decisions. Shopify built Sidekick, its Claude-powered assistant, partly to address it: Tomás can put his question about tents and stoves to Sidekick in plain words.